# How to Show an Agent's Reply While It Is Being Written

This guide uses curl with Stream Session Thread Events, a beta endpoint for Managed Agents in the Claude API, to display an agent's message before the message is finished.

**Step 1: open the plain stream.** With a session ID, a thread ID and an API key in environment variables, this command streams the thread's events:

```bash
curl https://api.anthropic.com/v1/sessions/$SESSION_ID/threads/$THREAD_ID/stream \
    -H 'anthropic-version: 2026-10-21' \
    -H 'anthropic-beta: managed-agents-2026-04-01' \
    -H "Authorization: Bearer $ANTHROPIC_API_KEY"
```

**Step 2: ask for previews.** Add the optional query parameter `event_deltas[]`, an array of `BetaManagedAgentsDeltaType`. Once it is set, the same connection also carries streaming deltas, named `event_start` and `event_delta`, which arrive while an event is still being produced and ahead of the event itself.

```bash
curl -g "https://api.anthropic.com/v1/sessions/$SESSION_ID/threads/$THREAD_ID/stream?event_deltas[]=agent.message" \
    -H 'anthropic-version: 2026-10-21' \
    -H 'anthropic-beta: managed-agents-2026-04-01' \
    -H "Authorization: Bearer $ANTHROPIC_API_KEY"
```

The `-g` flag keeps curl from reading the square brackets as a URL pattern.

**Step 3: render the fragments.** The value `agent.message` makes the stream send `content_delta` fragments of the message. Show them as a draft, since deltas are best-effort, and take the complete content from the final event.

**Step 4: add a second type if needed.** The parameter accepts one or more event types and may be repeated. Its two allowed values are `agent.message` and `agent.thinking`. Previews are sent only for the types you list, so the request in step 2 receives no thinking preview until `&event_deltas[]=agent.thinking` is appended.